**From specifications to tasks, and from findings to structure**

Turning a specification into actionable tasks is the purpose of one skill in the Notion plugin for Claude Code, and that skill is called Spec to Implementation. Giving structure to research findings is handled by a different one, named Research Documentation. The Notion Cookbook is where both originate, and they are two of four specialized skills that the plugin includes.